Customers and events are two of the areas of Baremetrics SaaS analytics that Claude can read. On the customer side the tools are `get_customer`, `list_customers`, and `list_customer_events`. For events there is also `list_events`, a tool distinct from `list_customer_events`. All four are supplied by the Baremetrics plugin, a read-only listing in the Claude marketplace.